`organization_banner_settings` and `claude_in_slack_settings` are update types in the Claude Compliance API. The first records a change to the organization banner setting, and the second records a change to the organization's Claude in Slack setting. Both are found in the `updates` array of a `ClaudeOrganizationSettingsUpdated` activity returned by `GET /v1/compliance/activities`. Their optional `current_value` and `previous_value` fields are typed `map[unknown]` or null, so they hold neither a boolean nor a string.